**Q: Surely the safest skill for Anthropic's Small Business plugin is one that asks "Ready to proceed?" at every step. More approval prompts can't hurt, can they?**

They can. The plugin's skill authoring reference considers three to five approval gates (pauses for the owner's go-ahead) healthy in a skill, and says nine makes the skill worse than doing the task by hand.

The wording is also wrong, because a gate must state what will happen before asking:

```
Good: 6 chase emails, one per carrier, totaling USD 2,340 in discrepancies,
      from your address. Send them?

Bad:  Ready to proceed?
```

The bad version asks the owner to approve something they can't see. The reference calls that a rubber stamp rather than consent, and warns that the first time it goes wrong, the owner stops trusting every gate in the plugin.